# Worked example: one row on a text-spec line

Suppose a plant using the Claude for Manufacturing plugin runs the quote-build skill on a part described only in text, with no drawing. The skill calls this a path A line. The geometry estimate has been confirmed, Fusion Manufacturing is not connected, and the recorded actuals for op 20 are flagged `probable_standard`.

The internal sheet opens, on the first line inside its delimiters, with: "ROM — rough order of magnitude. Path A: text specs, no drawing. Not a firm quote and not releasable as one." That label does not switch off the hours ladder, the skill's ranking of hour sources from rung 1 to rung 4. The ladder runs as usual and each hour gets its normal label.

**Rung.** Closed-job actuals would be rung 2, but actuals flagged `probable_standard` do not qualify. With plant data for setup and cutting, op 20 lands on rung 3, geometry-derived, and the column adds "why not higher", citing the flag. A superseded routing or an unconfirmed model would be reported the same way.

**Setup h and Run min/pc.** Setup hours and run minutes per piece each appear as low / expected / high, and every bound names its source.

**Other rungs and Variance drivers.** Any other rung that exists for op 20 is listed with its setup, its run and its variance against the basis. The drivers of a flagged gap are named, and a plant value recorded as assumed, such as a tool-change time marked `Basis: assumed`, carries its tag.

**Toolpath check.** This column reports a per-operation result only for the CAM path. Op 20 was timed on the feature path, which computes cut time from features and cutting data, so the entry reads "not run — feature path".